After moving an analyst off a pricing team, an administrator removes his repository access and wonders what happens to the repository files in his Claude project.

In Claude Desktop 20.12914.0 or later on third-party inference, files added to a project through the local GitHub connector are copies on the device. Claude Desktop removes them the next time the user opens the project's page or Claude works in the project, if the account can no longer open the repository, the user disconnects GitHub, or the admin blocks `get_file_contents`. Copies that somebody edited stay. All copies also stay while the user's GitHub sign-in is expired or revoked, while GitHub can't be reached, and while the GitHub IP allow list refuses the device, even after access to the repository is lost. Deleting the project deletes the copies.